**Recognizing a Managed Agents deployment in JSON**

JSON with an `id` beginning `depl_` and a `type` of `"deployment"` describes a deployment in Claude Managed Agents (beta). In the sample response for pausing one, `name` and `description` label it, while `agent`, `environment_id`, `vault_ids`, `resources`, `initial_events`, `schedule`, `budget`, `async_tools` and `metadata` sit alongside them. The sample also carries `status` and `paused_reason`, plus the time fields `created_at`, `updated_at` and `archived_at`. The Claude API calls this object `BetaManagedAgentsDeployment` and returns it from Pause Deployment.